**How do I find out from the compliance logs who is able to see a skill once it's accepted into our organization library?**

The `audience` field on the `org_library_submission_resolved` activity answers this; you get it from the Compliance API at `GET /v1/compliance/activities`. A value of "organization" means the whole organization can see the published entry. With "groups", visibility is limited to the groups listed in `installation_preference_group_ids`. The third value, "unspecified", shows up in two cases: when the submission was denied, and when it was an accepted update to an existing library entry that kept that entry's audience. An accepted record with "unspecified" can therefore just mean the audience stayed as it was.